Staff at a food distributor forecast weekly orders with a tool built on Claude Platform. Their organization already runs under Legacy zero data retention (Legacy ZDR), and the developer wants to move to a model that requires data retention without giving that arrangement up.

Models that require retention are called Covered Models, and the fit is the data retention exemption. The company requests it through the Enterprise Frontier Safeguards (EFS, in beta) application in Anthropic's Verification Portal. Once granted, supported Covered Models can be used under Legacy ZDR.

Three limits decide whether it helps. The exemption never switches Legacy ZDR on, so the organization must have it already. Only internal-use organizations qualify, and HIPAA readiness must not be turned on. An exemption obtained through this application also leaves out Cyber Verification Program requests.